"Why does every run report the same login failure?" asks an intern at a ferry-ticket company, who has been trying Anthropic's async tool loop example for the Claude Messages API on different package names. He also sees nothing between start and finish.

Both things are expected. The example's `run_tests` tool runs no real tests. It is a stand-in that sleeps for 10 seconds and returns a fixed summary, and the program sends no progress updates. In Python it looks like this:

```python
stop = threading.Event()


def run_tests(package: str) -> str:
    if stop.wait(timeout=10):
        raise RuntimeError("The test run was stopped.")
    # Real output is untrusted: escape its angle brackets.
    return f"{package}: 227 passed, 1 failed (test_login)"
```

Only the package name in the summary changes. The sleep is a wait on a `threading.Event`, so setting `stop` during those 10 seconds makes the run raise `RuntimeError("The test run was stopped.")`. When the intern swaps in a real suite, its output is untrusted and needs its angle brackets escaped.